# The `fields.json` file in the research-agent PDF skill

The research-agent demo in Anthropic's anthropics/claude-agent-sdk-demos repository includes a PDF skill whose FORMS.md explains how to fill out PDF forms. When a PDF has no fillable form fields, the data is added as text annotations, and their positions have to be worked out visually. Step 2 of that workflow is to create a file named `fields.json` that describes the form fields and their bounding boxes, and then to create validation images from it.

The file has two top-level keys. The `pages` key holds a list with one entry per page, each giving `page_number`, `image_width` and `image_height`, with the image dimensions in pixels. The `form_fields` key holds a list with one entry per field. A text field entry looks like this:

```
{
  "page_number": 1,
  "description": "The user's last name should be entered here",
  "field_label": "Last name",
  "label_bounding_box": [30, 125, 95, 142],
  "entry_bounding_box": [100, 125, 280, 142],
  "entry_text": {
    "text": "Johnson",
    "font_size": 14,
    "font_color": "000000"
  }
}
```

Every entry carries these six keys: `page_number`, `description`, `field_label`, `label_bounding_box`, `entry_bounding_box` and `entry_text`. A bounding box is a rectangle written as four numbers in the order [left, top, right, bottom]. The box around the label and the box for text entry should not overlap. In the entry above, the label's right edge is 95 and the entry box's left edge is 100, so the two stay apart.

Inside `entry_text`, the `text` value is what gets added as an annotation at the `entry_bounding_box` location. Two settings are optional: `font_size`, which defaults to 14, and `font_color`, which is written in RRGGBB format and defaults to 000000, or black.